**`skills.store` and rollback**

`skills.store` is the setting that keeps skills in a bucket for self-hosted Claude Managed Agents. Using it affects which releases can run on your database: after your servers run with it, 0.18.0 and earlier don't start there. If you plan to adopt `skills.store` when you upgrade to 0.20.0, wait until you're sure that you'll keep the new release.